# Annotated definition: a browser use toolset entry, line by line

The Claude API browser use tool is a client toolset: one entry in `tools` declares a fixed set of member tools that Anthropic defines and your application runs. This entry is valid for the Messages API:

```json
{
  "type": "browser_toolset_20260801",
  "configs": {
    "javascript_exec": { "enabled": true }
  },
  "allowed_callers": ["direct"],
  "cache_control": { "type": "ephemeral" }
}
```

**`configs`** is keyed by member name, and each value accepts only `enabled` and `defer_loading`. Deferral is therefore configured here, member by member, and not on the entry.

**`allowed_callers`** restricts who can call a tool. The line is redundant, since a tool without the property is treated as `"direct"`, meaning the model calls it in a `tool_use` block. On this toolset, `["direct"]` is also the only value accepted, and a code execution caller is rejected with an `invalid_request_error`.

**`cache_control`** sets a prompt-cache breakpoint. It sits at the top level of the entry, because member values inside `configs` can't hold it.

**What is absent.** `strict: true` and `input_examples` are rejected on toolset entries.

**Turning it into a deferred toolset.** With `defer_loading: true`, a tool is excluded from the initial system prompt and loaded once tool search returns a `tool_reference` for it, leaving any existing prompt cache entry valid. Three edits are needed:

1. Set `defer_loading` to `true` in `configs` for every enabled member, because differing values are rejected.
2. Remove `cache_control` from the entry and put the breakpoint on a non-deferred tool.
3. Declare a tool search tool that isn't itself deferred in the same request.

These placement and caller rules hold equally for `computer_toolset_20260801`.